A front-end developer's three-line fix missed the lighter review meant for tiny changes. The pull request also added a logo. The Claude Approvals condition in `.claude/approvals.yml` was `"pr/diff_lines <= 20"`. That fact holds the changed lines in the whole pull request, and one binary file, such as an image, can put the count above any number you set.

Conditions can also count files. `pr/files_changed`, `pr/files_added`, and `pr/files_removed` count over the whole pull request. `rule/files_changed`, `rule/files_added`, and `rule/files_removed` count only among the files that the rule's `paths` match. Comparing the two tells whether a pull request stays inside a rule's files:

```yaml
# under rules
  - purpose: "Two people, or one when only site files change."
    paths: ["site/**"]
    verdict: { claude: comments, seats: 2 }
    override:
      - { if: "rule/files_changed = pr/files_changed", verdict: { claude: comments, seats: 1 } }
```